The attendance and registration reports in the Zoom Events API each have their own read scope, as listed in the granular OAuth scopes reference of the partner-built Zoom plugin in Anthropic's knowledge-work-plugins GitHub repository. Every scope in this table is also available with `:admin` appended.

| Report | Scope |
|---|---|
| Event attendance (Live or Lobby) | `zoom_events:read:event_attendance` |
| Session attendance | `zoom_events:read:session_attendance` |
| Event registrations | `zoom_events:read:event_registration` |
| VOD (video on-demand) channel registration | `zoom_events:read:vod_registrations` |